On exceptions from the Claude API Java SDK, `errorType()` is the method that reports the API error type, the category string such as `"rate_limit_error"`. Java does not use the `.type` property found in the Python, TypeScript, Ruby and PHP SDKs. The exception classes are in `com.anthropic.errors`, where `AnthropicServiceException` is the base class that ends a most-specific-first catch chain.

```java
catch (AnthropicServiceException e) {
    System.out.println(e.errorType());
}
```